A developer at a law firm is building an eDiscovery (electronic discovery) exporter for the firm's Claude Enterprise organization. Her script walks everything attached to a claude.ai project and sends every entry to the same download routine, and she wonders why the entries don't all look alike.

The Compliance API's List project attachments endpoint returns attachments in two shapes, and the `type` field on each entry names the shape. A `project_file` is a file upload. A `project_doc` is a plain-text document. Each shape has its own content endpoint, so the exporter must branch on `type` for every entry: it calls Download file content for a `project_file` and Get project document content for a `project_doc`.

These endpoints are available only to Claude Enterprise organizations, and the calls need a Compliance Access Key with the `read:compliance_user_data` scope.